**We're on invoiced billing with Anthropic. I assumed every Sign in with Claude app sits in review after publishing, so how much lead time should I plan for?**

That assumption doesn't hold for your organization. When Anthropic invoices the Claude Console organization that owns the OAuth app, a Sign in with Claude app is live as soon as you publish it. Changes you make to the app afterward need no review either. The usual path is different: a published app normally shows **In review** unless Anthropic approves it at once, and edits such as a new name, logo, or homepage send a live app back to review. Signing in with Claude is a Beta Service, so endpoints, parameters, and behavior can change during the beta.